An FP&A manager building a model of a listed competitor notices that one year's profit includes a charge that will not repeat. He also realizes he never confirmed whether the figures are in thousands or millions, and he wonders what else he should have captured.

The data extraction checklist in the SEC Filings Data Extraction Reference, part of the 3-statement-model skill in Anthropic's anthropics/financial-services repository, covers both gaps. It calls for identifying the reporting currency and scale (thousands, millions) and for noting any non-recurring or one-time items to normalize. It also asks for the debt maturity schedule, extracted from the notes, and for depreciation and amortization (D&A) detail or useful life assumptions.

These four items sit alongside the checklist's requirement for 3 years of each statement and its yearly Net Income and Cash verifications.